`aws-external-anthropic:<Action>` is the pattern that IAM actions follow on Claude Platform on AWS, and `aws-external-anthropic:CreateInference` is one instance of it. Administrators use these actions in standard IAM policy syntax to allow or deny particular API operations on particular workspaces. The prefix serves a second purpose: `aws-external-anthropic` is also the service name used when a request to the platform is signed with SigV4.